A paralegal has an afternoon to cite-check an offer review with a dozen authorities and needs to know which to pull first.

If the review came from the hiring-review skill in the employment-legal plugin of Anthropic's claude-for-legal repository, each citation should carry a label. The skill tells Claude to tag every citation with where it came from:

- `[Westlaw]`, `[CourtListener]` or the MCP tool name for citations retrieved from a legal research connector;
- `[web search — verify]` for web-search citations;
- `[model knowledge — verify]` for citations recalled from training data;
- `[user provided]` for citations the user supplied.

According to the skill, citations tagged `verify` carry higher fabrication risk and should be checked first, so those two groups are where the paralegal begins. The skill also instructs Claude never to strip or collapse the tags.